**Cosine distance**

Cosine distance is calculated as `1 - cosine similarity`, where cosine similarity is the cosine of the angle between two embedding vectors. The term appears often in vector database documentation, so developers building a retrieval-augmented generation (RAG) pipeline for Claude are likely to meet it. The subtraction flips the scale, and smaller numbers mean more similar:

- 0.0 is very similar.
- 1.0 is perpendicular.
- 2.0 is completely opposite.